# Decision guide: which marketplace should receive a new plugin?

A marketplace is the collection that holds a plugin. With the Plugins API (Claude Enterprise organizations only, excluding those with HIPAA readiness enabled), the optional `marketplace_id` field of `POST /v1/organizations/plugins` picks the destination. It travels in the `multipart/form-data` body next to `files[]`, which holds one `.zip` or `.plugin` archive or a part per file, and the optional `release_notes` of up to 5,000 characters.

**Omit `marketplace_id` to use the library marketplace.** It is the default and is created the first time it is used. Watch skill names here: if a skill in the plugin is named like an existing organization skill, the create fails with `409` `skill_name_taken`. You then rename the skill or remove the organization skill in claude.ai.

**Send `marketplace_id` to use a named marketplace.** It must be organization-owned and `manual`. Other choices fail:

| Destination | Result | Next step |
| --- | --- | --- |
| Synchronized from Git | `400` | Change the repository, or use another `manual` marketplace |
| Already at 1,000 plugins | `400` | Use another `manual` marketplace |
| A member's personal marketplace | `403` | Choose an organization-owned `manual` one |
| Not a marketplace of your organization | `404` | Take the ID from `GET /v1/organizations/plugin_marketplaces` |

A `400` can also mean that the upload breaks the upload requirements, and a request body over 200 MB returns `413`.

**Do not test an ID by listing plugins.** `GET /v1/organizations/plugins` accepts `marketplace_id` as a filter, combined by AND with `owner_type`, `owner_user_id`, and the `created_at` filters. An ID that matches nothing in the organization returns an empty page there, while the same ID returns `404` on create.